Priya builds internal tools at a logistics firm whose cloud work all lives in AWS. She wants an AI coding assistant in her terminal and in her editor, and she would like the model calls to go through the company's AWS account.

Claude Code can run through Amazon Bedrock, the AWS service that gives an account access to Claude models. For the Claude Code CLI and the IDE extensions there are two ways to set it up. One is the login wizard, which walks a person who has AWS credentials through the Claude Code side of the configuration. The other is manual setup through environment variables, which suits cases such as CI or a scripted enterprise rollout. Since Priya is configuring her own laptop, she runs `claude`, selects **3rd-party platform** at the login prompt, picks **Amazon Bedrock**, and follows the wizard.